Seeing zero deltas for a content block in a Claude Messages API stream is expected in certain cases, since some blocks come whole. During a server-side fallback, the `fallback` block at each model boundary arrives this way. So do server tool results, for example `web_search_tool_result`. The third case, `redacted_thinking`, has an exception: it arrives without `content_block_delta` events unless the request asks for token estimates.